**Decision guide: the display title you want is already taken**

Custom Skills, the expertise packages that an organization uploads for Claude, must have distinct display titles. In the Anthropic Python SDK the title is the `display_name` given at upload. The Claude Cookbook tutorial on custom Skills (published October 15, 2025) names three responses to a clash.

**First, find out whether there is a clash.** List the custom skills and test each name against the titles you are about to use. Collecting the matches changes nothing in the workspace, so deletion remains a separate choice.

```python
existing = client.skills.list(source="custom").data
conflicting_skills = [
    s for s in existing if s.display_name in skill_titles_to_create
]
```

**Then choose.**

| Situation | Response | Consequence |
|---|---|---|
| You are testing and want a clean slate | Delete the existing skill (recommended for testing) | The skill and all its versions are removed |
| You want a new skill beside the old one | Use a different title, such as one with a timestamp or version number | Nothing is deleted |
| You want to change the skill you already have | Update it with a new version | The existing skill stays in use |

**If you delete, know the scope.** `client.skills.delete(skill_id)` acts on the whole skill, and every version goes with it. A loop over the collected matches clears them all:

```python
for s in conflicting_skills:
    client.skills.delete(s.id)
```

The tutorial leaves its own cleanup loop commented out, so that it runs only after the reader has seen the conflicting names and uncommented it.